**Q: While waiting on my connector, Claude Code said it couldn't check with claude.ai. Do I retry by hand or will it?**

Two messages from `claude mcp add --web` look alike here and behave differently.

With `Couldn't check with claude.ai`, the command continues and keeps trying by itself, unless the message starts with `Stopped waiting`. If failures continue, check your network or sign in again, then rerun the command:

```bash
claude auth login
```

With `Claude Code can't read your claude.ai connectors, so it won't check again`, the command stays running but makes no more checks. Press Enter to retry. If that attempt also fails, run `claude auth login` and then run `claude mcp add --web` again.